Developers building agents and orchestration on the API, Heads of AI, and platform engineering and architecture leaders who own model strategy and internal evals are the people Anthropic invites to one of its on-demand sessions. They see eval results covering intelligence and cost, plus how the advisor pattern, where a smaller and cheaper model works under a strategy set by Claude Fable 5, runs on the Claude Platform. That webinar is "Building on the Claude Platform: Claude Fable 5 and model orchestration patterns."